Credential rules in Claude Platform's Admin API vary by endpoint. The API, which manages an organization programmatically, accepts three credentials: a Console Admin API key, an access token with the `org:admin` scope, and a personal or service account key scoped to the organization. The service-account, federation-issuer and federation-rule endpoints take only the `org:admin` access token. In a Claude Console organization, sensitive actions, with inviting a member as one example, also accept only that token by default.